**Q: I volunteer at a pantry and always thought of FreshTrak as the check-in screen behind the desk. What can the people we serve do with it themselves?**

Check-in is where FreshTrak started, but Mid-Ohio Food Collective, which makes it, has rebuilt it with Claude into a platform that neighbors (the Food Collective's word for the people it serves) use directly. Anthropic's case study describes a mobile app in which a neighbor can find food, create a profile and reserve a visit at participating pantries. The app also offers nutrition guidance, healthy recipes, health referrals and the other assistance that a person qualifies for. At the time of the case study, the FreshTrak mobile app was described as launching that fall.